Organizing an Evernote account from Claude involves its notebooks, Spaces and tags, and several tools are named for them. Notebooks have `create_notebook`, `rename_notebook` and `move_notebook`. For Spaces there are `create_space` and `get_space`, while `create_tag` and `edit_tag` deal with tags. These seven names are among the tools shown on the Claude marketplace page for the Evernote plugin.